**True or false: five claims about Safety Cases**

All five statements concern Enterprise Frontier Safeguards (beta), in which Anthropic sends a Safety Case to ask your team to investigate a set of messages.

**"A submitted finding can be corrected at any time."** False. Anthropic counts the first valid response file that it reads, and that response is final. You can replace the file only up to that point.

**"Switching buckets is harmless once the response is uploaded."** False. If a workspace's safety data bucket or Case bucket is changed or removed first, Anthropic might not read the response. Respond to the open Safety Cases, wait until they close, and then make the change.

**"The `respond_by` time in a Safety Notice moves the deadline."** False. A Safety Notice is a message from Anthropic, and its `respond_by` states when Anthropic asks for an answer, or is `null`. The 7 calendar days to respond to a Safety Case stay as they are.

**"A notice can refer to no case at all."** True. `case_ids` lists the `id` of each Safety Case involved, and an empty list makes the notice about your organization as a whole. The `message` text runs to 2,000 characters at most and never quotes a Transcript.

**"A Transcript reproduces the API call exactly."** False. A Transcript is a JSON object, found through `object_key` in the Safety Case file, with one message's `request` and `response` in the Messages API's format. It includes the `metadata` that you sent, with `user_id`. Thinking blocks are removed, MCP server tokens are redacted, images or documents can become placeholders, and `response` can be `null`.